**Q: `maxTokens` from `get_context_usage()` is smaller than my model's context window. Should I read `rawMaxTokens` to get the full size?**

That won't help, because `rawMaxTokens` carries the same value as `maxTokens`. In the Python Agent SDK's `ContextUsageResponse`, returned by `ClaudeSDKClient.get_context_usage()`, `totalTokens` is the session's current context usage and `maxTokens` is the window that usage is measured against. That window is the model's context window, or the lower auto-compaction window when one applies. A smaller figure like yours is what you see when the auto-compaction window is in effect.

```python
def remaining(usage):  # a ContextUsageResponse
    return usage["maxTokens"] - usage["totalTokens"]
```

The result is the room left in the measured window, which can be less than the room left in the model's full window.